A trade reporter covering the accounting industry is drafting a story on why one of the biggest firms picked a particular AI developer as a partner, and she needs the firm's own reasoning. Todd Lohr, KPMG US Vice Chair and Head of Client Technology & Innovation, gave it in an Anthropic interview dated November 23, 2026. He said KPMG had followed Anthropic very closely since its founding, and that Anthropic's mission "was intriguing from a partnership perspective because we share a lot of the same values." Lohr then turned to trust, which he called foundational at KPMG. By his account, clients expect trust across KPMG's core business of audit, tax, and advisory, and trust is what underpins confidence in the capital markets.